A linked project on Claude Models on Google Cloud (Google managed) is a Google Cloud project tied to the Anthropic organization that creates a platform's user profiles. The link can give zero data retention (ZDR) to all end customers in the project once the platform's company accepts ZDR terms. Removing the link is not a remedy within the platform's reach, because a platform can't unlink a project itself.